**If maintenance runs with no human kicking it off, what keeps one stage's bad output from flowing into the next?**

An independent confidence gate sits between the stages. Anthropic's AI-native SDLC playbook (August 2026) says that Stage 6: Maintenance runs headless, meaning without a person launching the steps, and that the gate decides whether the previous stage's output continues or is escalated to a human. The gate takes one of two forms: a deterministic check or an adversarial reviewing agent. The playbook's example is a continuously running monitoring agent that responds to a newly raised bug ticket by creating an intent.md planning file, which could then flow through the requirements, plan, build, test, and review phases.